# Lint rules for checked-in agent definitions

A team that keeps Claude Managed Agents definitions in version control can catch several `model` mistakes before calling the API. An agent is a persisted configuration whose `model` field is either a model ID string or an object. These rules describe a simple linter for the JSON.

**Rule 1: no top-level `inference_geo`.** Developers used to the Messages API put this geography setting at the top of the request, where that API expects it. In Managed Agents it is nested in `model`.

```json
{"name": "Triage", "model": "claude-opus-5-6", "inference_geo": "us"}
```

The linter rejects that body and suggests:

```json
{"name": "Triage", "model": {"id": "claude-opus-5-6", "inference_geo": "us"}}
```

**Rule 2: `effort` belongs in the `model` object.** A definition that sets effort needs the object form, such as `{"id": "claude-opus-5-6", "effort": "high"}`.

**Rule 3: only known level names.** The permitted set is `low`, `medium`, `high`, `xhigh` and `max`. Passing this rule doesn't prove that a given model supports the level.

**Rule 4: allow both `effort` spellings.** The string `"high"` and the object `{"type": "high"}` are both accepted input, so neither is flagged. Definitions copied from a create or update response will contain the object, because responses echo effort that way.

**Rule 5: one geography per roster.** For an agent that coordinates a multiagent roster, collect `inference_geo` from the coordinator and from each member. The result must be a single shared value or no value anywhere. A coordinator on `"us"` with a member on `"global"` fails, and so does a pinned coordinator with an unpinned member.